**Worked example: which organizations need a new BAA for Claude Enterprise?**

Three organizations plan to process protected health information (PHI) through Claude. All three therefore need the HIPAA-ready offering with a Business Associate Agreement (BAA). That offering is built for HIPAA-covered entities and their business associates: healthcare providers, health plans and insurers, healthcare data processors, business associates that handle PHI for covered entities, and other HIPAA-regulated entities.

**A health insurer with an older API agreement.** The insurer signed a BAA for Claude API usage in October 2025 and now has an Enterprise plan. A BAA signed for the API before December 2, 2025 covers API usage only and does not extend to the HIPAA-ready Enterprise plan. The insurer must sign a new BAA with its Anthropic account team. A BAA signed after December 2, 2025 can cover both API usage and the Enterprise plan under a single agreement.

**A clinic with no BAA yet.** The clinic is on a self-serve Enterprise plan. If it is eligible, its Primary Owner can enable HIPAA directly from organization settings. No sales or legal cycle is involved, because the BAA is click-to-accept within the flow and there is no separate document to sign and return. Should the clinic's counsel want to edit a clause, the self-serve flow doesn't allow it: the BAA there is a standard agreement and can't be modified.

**A healthcare data processor on a Team plan.** Its type of business fits the offering, but its plan does not. Team plans can't enable HIPAA, and neither can the individual Free, Pro, Max, and Ultra plans. The processor needs an Enterprise plan, either self-serve or sales-assisted.